**Why an agentic search run shows so few input tokens**

A total of 624 input tokens beside 21,863 output tokens looks too small for three research questions, yet that is what the Claude Cookbook's Python agentic search demo with `claude-sonnet-5-5` reported on the Messages API. Prompt caching explains it. With caching enabled, the `input_tokens` counter covers uncached billed input alone and leaves out the cache reads that make up most of the context. One earlier single-question run showed 130 uncached input tokens next to 39,703 cache-read tokens. The field that holds the larger number is `usage.cache_read_input_tokens`.